Each semester, a coding bootcamp creates new instructor cohorts and retires old ones. Its developer has an Enterprise Admin API key with `read:members` and `write:members`, used for inviting staff to the Claude Enterprise (claude.ai) organization, and assumes it will also let a script build the cohorts as groups.

Groups have scopes of their own in the Admin API. Group `GET` endpoints, such as `GET /v1/organizations/rbac_groups`, need `read:rbac_groups`. Group `POST` and `DELETE` endpoints need `write:rbac_groups`, which applies to `POST /v1/organizations/rbac_groups` for a new cohort and `DELETE /v1/organizations/rbac_groups/{rbac_group_id}` for a retired one. A script that first reads existing groups and then changes them needs a key covering both kinds of request. A read-only `read:org_audit` key can make the `GET` calls too, but not the writes. Group endpoints are not available to Claude Console organizations.